Volunteers at a community choir keep arriving early for rehearsals on the group's website or mistyping the passcode. Dmitri, who codes the site on weekends, would like the logs to tell these cases apart.

The site embeds Zoom with Meeting SDK Web Component View. The Component View skill in the partner-built Zoom plugin for Claude (anthropics/knowledge-work-plugins) catches errors from `client.join()` and switches on `error.reason`, the error code. It handles three values: `WRONG_MEETING_PASSWORD` for an incorrect password, `MEETING_NOT_START` for a meeting that has not started, and `INVALID_PARAMETERS` for invalid join parameters. Any other code falls to a default case that logs `error.message`, the description.

```javascript
switch (error.reason) {
  case 'WRONG_MEETING_PASSWORD':
    console.error('Incorrect password');
    break;
  case 'MEETING_NOT_START':
    console.error('Meeting has not started');
    break;
  case 'INVALID_PARAMETERS':
    console.error('Invalid join parameters');
    break;
  default:
    console.error('Join failed:', error.message);
}
```

The switch goes inside the `catch (error)` block around `await client.join()`.